Searching a state file for the token that a deployment uses for its GitHub repository turns up nothing, and the same goes for the secrets of a vault credential. Other Managed Agents values configured through the beta Anthropic Terraform provider, agent system prompts among them, are stored there. The two missing kinds of value are exceptions because the provider defines them as write-only arguments, which go to the API and are kept out of state.